**Needing a language runtime on self-operated hosts**

An agent's task calls for a particular language runtime and a few packages, and its Claude Managed Agents (beta) sandbox runs on your infrastructure. Don't count on the set that Anthropic preinstalls, since that set belongs to the cloud sandbox and is one of the features a self-hosted sandbox gives up. The runtime will be present only if it is provided by the program you run to execute the agent's tool calls, known as the worker.